**Q: Which settings does a Claude Tag Slack workspace have, and who wins when several levels set the same one?**

The `settings` attribute returned by the `anthropic_beta_claude_tag_slack_workspaces` data source, part of the Anthropic Terraform provider (public beta), has six members: `enabled` (whether Claude is on), `environment_id`, `guest_policy`, `instructions`, `model` and `reply_mode`. A value can be set at more than one settings level, such as the organization's Slack defaults or the workspace itself. For `enabled`, `environment_id`, `guest_policy` and `model`, the nearest settings level that sets the value decides. The remaining two follow other rules: `instructions` from every level are joined, broadest first, and `reply_mode` is stored only by a channel.